Where does a retained request go when it was sent to Claude on Amazon Bedrock for an end customer with no Enterprise Frontier Safeguards (EFS)? EFS would have kept the prompt and response in storage that the customer controls. Without it, the platform serving that end customer sends only a user profile ID and no project. If the request is retained, both its storage and its review fall to Amazon.